Priyanka runs IT for a logistics firm, and she switched on Bash command isolation for every developer laptop. Weeks later she learned that a few Linux machines lacked a required package, and Claude Code had been running commands on them with no isolation.

Claude Code's `sandbox.failIfUnavailable` setting addresses this. It is a Boolean that defaults to `false`. When it is `true` and `sandbox.enabled` is also `true`, Claude Code exits with an error at startup if the sandbox can't start because the platform is unsupported or the dependency check fails.

```json
{
  "sandbox": {
    "enabled": true,
    "failIfUnavailable": true
  }
}
```

One exception matters to her. In an Anthropic-hosted environment, Claude Code can start anyway and run commands unsandboxed, even with the key set to `true`.